The non-promptable marking on a user profile lets that one profile stand for most end customers of a non-promptable Enterprise Frontier Safeguards (EFS) offering on Claude Platform. End customers are the business's own customers. Those who must be eligible, because they store their own safety data and review their own Safety Cases, are excluded, and each needs a separate user profile. Sharing has a consequence: a restriction or ban on the shared profile affects every end customer it covers.